**Fewer messages after restarting a walk. Bug?**

*I got this from the Claude Compliance API, restarted as told, and some messages from my first pass are now gone:*

```text
The page cursor has expired. Restart the walk without a page parameter; results will reflect the current retention boundary.
```

This is expected. That 400 `invalid_request_error` comes from the local session messages endpoint, `GET /v1/compliance/apps/sessions/local/{session_id}/messages`, whose cursors expire 24 hours after the walk (one pass through the pages) began. Dropping `page` and starting over is the right fix. The new walk, however, applies the retention boundary in effect when it starts. Any message that aged out of the retention period between your two attempts is no longer returned, so the second pass can be shorter than the first.